A translation agency's tool starts one sandboxed agent per client, and each client pays for its own Claude usage. The developer has a `user_oauth` configuration profile at `configs/customer.json` but doesn't know where the client's short-lived credential goes.

With Linked billing (Claude Platform OAuth, beta), that credential is the customer's OAuth access token. It goes in `credentials/customer.json`, inside the same configuration directory, so the `configs` and `credentials` folders sit side by side:

```json
{
  "type": "oauth_token",
  "access_token": "sk-ant-oat01-...",
  "expires_at": 1793635200
}
```

The `expires_at` field is the moment the token expires, in Unix seconds. Timing matters at two points. The file must be written before the agent starts, and it must be written again right after every refresh that the back end performs. A token lasts at most 1 hour, and the earlier one stops working within a few minutes of a refresh.